A data analyst queries her warehouse through an MCP server in Claude Code. Wide result tables keep exceeding the allowed response size, so she has been splitting every query into small batches.

The limit is `MAX_MCP_OUTPUT_TOKENS`, the maximum number of tokens allowed in MCP tool responses. It defaults to 25000, and she can raise it:

```bash
export MAX_MCP_OUTPUT_TOKENS=40000
claude
```

Two exceptions decide whether this helps. A tool that declares the `anthropic/maxResultSizeChars` annotation uses that character limit for its text content instead, although image content from such a tool, like a rendered chart, is still subject to `MAX_MCP_OUTPUT_TOKENS`. For a tool without the annotation, a successful text result longer than 50,000 characters is saved to a file regardless of this variable.